**Q: Some of my Common Room contacts failed for lack of a phone number, and others because the provider's quota ran out. What now?**

Each has its own fix in the contact-actions skill of the Common Room plugin. When the failure is a missing email or phone, either skip the contact or find and save the detail first. Sequences need an email and call lists need a phone number. When a provider quota has been reached, wait for the reset and then rerun the failed contacts. The skill has Claude offer that rerun rather than start it alone, so it goes ahead only once the cause is fixed and the seller agrees.